An installation of Claude Desktop on third-party (3P) that fails on Windows with error `0x800B010A` matches a missing root certificate. The case to watch for is an organization whose Windows policy disables automatic root certificate updates. Look in the Local Machine **Trusted Root Certification Authorities** store of each device before rollout: either **DigiCert Assured ID Root CA** or **DigiCert Trusted Root G4** must be present, and one is enough.